**Accepted values for `organization_id` on plugin reads**

Two forms of value work in the `organization_id` query parameter of a Plugins API (Admin API) read: a linked organization's UUID, or its `org_`-prefixed ID. The parameter redirects a Compliance Access Key that covers a Claude Enterprise parent organization to the linked organization it names. When the parameter is left out, that key reads the linked organization in which it was created. Either way, one call returns data for one organization only.

```text
?organization_id=91012d09-e48b-438e-a489-1bebfd8fa6f9
```